**If we leave dynamic workflows enabled on self-hosted Claude Managed Agents 0.20.0, how big can a run get? I figure nothing starts unless a user asks for it, so I'm not too worried.**

A single workflow run can launch as many as 1,000 agents, and a user request isn't required. Any agent whose `multiagent` type is `multiagent_20261001` is able to begin a run on its own initiative. Dynamic workflows are also on by default in 0.20.0, so this applies unless you've disabled them.

If you keep them on, put a limit on what a run spends. If you'd rather not have them yet, set the server setting `workflows.enabled` to `false`.